**Q: I'm starting a new project with Claude Code. I assume step one is writing a big, thorough CLAUDE.md before I do anything else?**

Claude Academy's Claude Code 101 course recommends the reverse: begin the project without one. CLAUDE.md is the Markdown file in the project root that gives Claude Code persistent memory, and working without it for a while shows you where you constantly have to course-correct Claude. Those recurring corrections tell you what the file needs to say. The result is a CLAUDE.md that stays compact and holds only the necessary information. When you've seen enough and are ready to create the file, run `/init` in Claude Code and Claude will generate one for you.